Priya leads a mobile team and has written four Claude Code plugins for it. She keeps them in a chat thread as attachments, and every week someone asks where the latest copy of one lives. She wants a single place that lists all four and lets teammates install them on their own.

A Claude Code plugin marketplace does this. A marketplace is a directory or repository containing a `.claude-plugin/marketplace.json` file, which lists the plugins and says where to fetch each one. Priya writes that file with an entry for each of her four plugins and pushes the directory to a git host. Anyone who has access to the repository then registers it in Claude Code with one command and installs her plugins from it. A teammate without access to the repository needs that access first.